**How fast does revoking a customer-managed key work?**

*Q: I disabled our KMS key a few minutes ago and requests to our Claude Platform workspace are still going through. Did the disable fail?*

Not necessarily, because the effect can lag. On Claude Platform, provided the customer-managed key (CMEK) has already taken effect on the workspace, requests begin failing up to an hour after you revoke or disable it, and they can keep succeeding until then. Decryption follows a similar timeline: within about an hour of the key being disabled, Anthropic can no longer decrypt the data it protects. Check the condition too. A key attached to a workspace already serving traffic can need up to a day to take effect.